How remote agents (AI agents running in the cloud) are changing software development is the subject of an on-demand session hosted jointly by Anthropic and Augment Code. Billed as a technical deep dive, it has one featured speaker from each company: Lior Neumann of Augment Code and Cal Rueb of Anthropic. The webinar's full title is "Scaling development with remote agents: Best practices and deep dive with Augment Code".